What Claude wrote, how many tokens the call used and why the reply stopped are all reported in the JSON of a non-streaming Messages API response. The written output is split into typed blocks inside an array called `content`. The token counts for input and output appear as `input_tokens` and `output_tokens` within an object called `usage`. The reason for stopping is not nested in either of those; a client of the Claude API finds it in the top-level field `stop_reason`.